**Working with an Asana AI teammate compared with training one**

Asana calls its AI agents "AI teammates." One of their key features is shared memory, which lets an agent retain information from previous instructions so that multiple users can reuse it and complete tasks faster. "AI teammates can be coached and trained as if they were a person on your team," said Arnab Bose, Asana's Chief Product Officer, in an Anthropic article dated September 29, 2026. Shared memory has one role-based restriction, shown here.

| Action | Admins and editors | Everyone else |
|---|---|---|
| Give feedback on a task | Yes | Yes, for the current task only |
| Commit feedback to permanent memory | Yes | No |
| Undo or delete from permanent memory | Yes | No |

Bose described the split as intentional and used his own position as the example. Asana's communications team owns the company's voice and tone, so its members would be the editors and admins of an agent that writes. Bose can draft with such an agent, but he cannot modify its behavior. Most people never need to learn concepts like skills, behavior, and memory, he said: "There are one or two people on the team who become experts, they set it up correctly, and all the other human beings on the team get the same benefits going forward."

Anthropic's article draws three recommendations from this arrangement. Subject matter experts inside the business should help build the agents a team uses. The team that owns the standard an agent applies, such as brand voice or planning conventions, should own or administer that agent. Memory should be built during the work, by asking the agent to remember decisions worth keeping or to delete ones that are no longer relevant or true.